**Q: If we hold our own encryption keys for Claude, that means Anthropic can never review our content, right?**

That goes further than the feature does. Customer-managed encryption, which is available to qualifying customers, places the encryption keys for Claude's retention store in your own key management system (KMS). What it gives you is control over key custody.

It does not control Anthropic's narrow safety review. Retained data is processed by automated safety systems for potential harm, and content flagged for potential serious harm is reviewed by a small, designated set of safeguards personnel under contractual confidentiality. Holding the keys in your KMS leaves that process in place. Check first whether your organization qualifies, since not every customer does.